**I'm new to Markifact. I assumed the `getting-started` skill in the Google Tag Manager by Markifact plugin is the one that audits my containers. Is it?**

No, container audits belong to the plugin's other skill, `google-tag-manager`. The `getting-started` skill in Google Tag Manager by Markifact, a plugin for Claude, teaches you how to use the Markifact plugin itself. It covers discovering and running marketing operations, selecting connections and accounts, and working with files. Its description in the claude.com marketplace says to use it for onboarding or for guidance on the plugin's workflow, which fits someone new to Markifact who needs to learn how to pick an account or find an operation to run.